A different compiler or math library can print a floating-point value with slightly different digits, even when rewritten code computes the same thing as the legacy code. Masking is the wrong tool for this in the code-modernization plugin's equivalence comparison. The case instead gets an allowed margin, `rel` or `abs`, plus a `why` explaining it. Only numbers containing a decimal point or exponent benefit from the margin; all remaining bytes must match exactly, and the result shows that the margin was used. The `modernize-transform` command names this per-case setting `tolerance`.